**The service makes you swap a long-lived secret for a short-lived session token first. Should the agent do that step?**

Do the exchange in your own code, then put the resulting token in the vault. Claude Managed Agents (beta) `environment_variable` vault credentials protect a secret in one direction: a placeholder in an outbound request is replaced with the real value at egress. Substitution doesn't apply to incoming responses.

So if a client in the sandbox uses the stored secret to request a session token, as in an OAuth client-credentials grant, the token that comes back arrives in the sandbox unredacted. Storing the already exchanged token as the credential's `secret_value` avoids that, because the sandbox then holds only a placeholder for it.